**I figured a plugin with no install setting is simply open to everyone in the company. True?**

Not by default. In the Claude Enterprise Plugins API, a plugin in an organization marketplace that has no setting of its own takes the marketplace's `default_installation_preference` as its organization-wide value. If that default was never set, it is `not_available`.

To change it for all such plugins at once, send `default_installation_preference` to `POST /v1/organizations/plugin_marketplaces/{marketplace_id}`. Plugins added later pick up the default too, while plugins holding their own organization-wide setting keep theirs. A member's personal marketplace works differently: the field is `null` there, and that POST returns `403`.